Connecting a Claude Code plugin to an external service through the Model Context Protocol involves a choice of server type in the plugin-dev workflow: a hosted server uses SSE, and a local one uses stdio. Claude records that choice along with the command and args (using `${CLAUDE_PLUGIN_ROOT}`) and whatever environment variables are needed. An `extensionToLanguage` mapping is added only in the LSP case. Setup instructions are provided, and the README lists the required environment variables. The configuration goes into `.mcp.json`, as laid out in Phase 5 of `/plugin-dev:create-plugin`.